If hanging appears while working with telemetry in Claude Code, a clean installation of Claude Code may be needed. Two places cover common problems: the official Claude Code troubleshooting docs (https://docs.anthropic.com/en/docs/claude-code/troubleshooting) and a file named `troubleshooting.md`. Both the warning and the two pointers come from the Claude Code ROI guide, `claude_code_roi_full.md`, which lives with that troubleshooting file in the anthropics/claude-code-monitoring-guide repository.